**Sandbox file copying by deployment type**

File copying is how a self-hosted Claude Managed Agents server moves files into and out of agent sandboxes. When it begins depends on the deployment:

- **Docker Compose:** copying starts as soon as the Files API (preview) is turned on.
- **Kubernetes:** copying is an additional step that you turn on yourself.
- **Workers that you start yourself:** these need another way to move data in and out.